**Q: I exported `OTEL_RESOURCE_INCLUDE_HOST=1` in my shell, which I figured beats any settings file. Still no `host.name` from Claude Code. What else could be overriding it?**

The shell doesn't win here. When a managed or user settings file sets `OTEL_RESOURCE_INCLUDE_HOST` to `0`, that `0` stays in force even though you set `1` in your shell or in a lower-precedence file. Edit the `0` itself, or ask your administrator if it comes from managed settings.

Timing is the other thing to check. Claude Code reads this variable a single time, at startup, so a value set after the session began has no effect until you start a new session. The `host.name` and `host.id` attributes also require Claude Code v2.1.326 or later.